**Handling preserved-thinking request captures**

Preserved-thinking request captures are unredacted Claude API request bodies, recorded to find edits that invalidate `thinking` blocks on models such as Claude Fable 5.2. Four rules govern them:

- Keep them outside the repository, or ignored by version control.
- Never commit them, or any eval set derived from them.
- Run the analysis scripts, `drop_block_probe.py` and `prefix_diff.py`, on a machine that may hold that data.
- Delete the captures when the work is done.